A stale label reading `team` keeps showing up on a library catalog's reading-suggestion assistant. The developer read the labels, deleted that entry from the dictionary, sent the rest back, and found `team` still there.

This is how `metadata` works on an agent in Claude Managed Agents, which is in beta under the `managed-agents-2026-04-01` header. Updates merge `metadata` one key at a time. A key in the request is added or updated, and a key missing from the request is preserved, so omission never deletes anything. Deletion takes an explicit `null` value for that key, written `None` in Python:

```python
updated = client.beta.agents.update(
    agent.id,
    metadata={"team": None},
)
```

The other labels do not need to be resent, since they stay as stored. Array fields such as `tools` behave differently: a new array fully replaces the old one.